Two views are planned for a comic-lettering tool's ops console: a "biggest hours" list and a left-to-right timeline of Claude usage. The developer was about to fetch everything and sort it in the browser, but the beta Usage and Cost Analytics API can return either order.

Rows from `GET /v1/organizations/analytics/usage` and `/cost` are ranked by `order_by`, largest first, which suits the first view. For the timeline, `order_by=time` together with a bucket width gives a time series. That series begins with the newest bucket, and adding `order=asc` makes it begin with the oldest:

```
starting_at=2026-09-10T00:00:00Z&ending_at=2026-09-11T00:00:00Z&time_bucket_width=1h&order_by=time&order=asc
```

Setting `time_bucket_width` requires `ending_at`. Hours whose bucket is empty have no row, so the timeline places each row by its time instead of by its position in the list.